Tomás wants to hit his monitoring MCP server from many sessions through mcpdo. He already has a live stream following one resource, and he doesn't want the test to break it or to leave dozens of connections to clean up.

On an mcpdo connection, `--load-connections`, `--load-churn` and `--load-subscribers` open their extra sessions inside the daemon, from the connection's stored settings. They use stored credentials only, so Tomás must connect first. The connection's own client is always the first session. The extras never appear in `connections/list`, and they close when the run ends. Extra sessions need an HTTP or SSE server.

His stream is safe too. If the connection is already subscribed to the `--load-subscribe` resource through a running `resources/subscribe` stream, the run listens on that subscription and leaves it subscribed afterward.